### Comparing `stop_reason` to a string never matches

*On `session.status_idle` in Claude Managed Agents I test whether `stop_reason` equals "requires_action", and the branch never runs. What am I missing?*

`stop_reason` is an object, so the value you want is one level down, in its `type`:

```json
"stop_reason": {
  "event_ids": [
    "sevt_123"
  ],
  "type": "requires_action"
}
```

Compare `stop_reason.type` instead. You picked the right field: `stop_reason` on `session.status_idle` explains why the session stopped and what type of further action the user must take. With `"requires_action"`, the object can also include an `event_ids` array, as shown above. That type means the session is blocked on something from you, such as a `user.custom_tool_result` or a `user.tool_confirmation`.